**Adding one environment variable without losing the rest**

To give the Claude Code CLI subprocess one extra or changed variable while keeping the parent process's variables, a caller of the Claude Agent SDK for TypeScript copies `process.env` into the object:

```ts
env: { ...process.env, MY_VAR: "x" }
```

The spread is needed because of a breaking change in release 0.2.113, which restored replacement semantics: the supplied object took the place of `process.env`. Release 0.2.111 had switched to layering it on top of the inherited environment. The option concerned is `options.env`.